**We rolled out Claude Desktop on 3P a while ago, and now my manager keeps asking what different kinds of work cost us. Can I slice that using labels that make sense for us?**

Tags fit that need. They are a beta part of the OpenTelemetry export in Claude Desktop on third-party (3P), and they show what work costs, broken down by a tag that your organization defines. The categories are yours to choose.

Tags belong to the export that sends session activity to your own OpenTelemetry collector, so you need that export set up first. It is off until then, and it operates independently of the telemetry sent to Anthropic. Traces, the export's other beta part, answer a different question: they supply spans for model requests and tool executions.